# Code review: dollar signs in a Claude Code skill body

A teammate submitted this body for a Claude Code skill's `SKILL.md`:

```markdown
Write a price note for $0.
The base fee is $1.00 and the add-on is \\$1.
Region: $2
```

**Comment 1, on `$0`.** This is correct for the first argument, because `$N` is shorthand for `$ARGUMENTS[N]` and indexes start at zero. Callers should quote multi-word values, since indexed arguments use shell-style quoting: in `/my-skill "hello world" second`, `$0` is `hello world` and `$1` is `second`.

**Comment 2, on `$1.00`.** The `$1` is a placeholder for the second argument. Write `\$1.00` to get a literal dollar sign. The escape applies to a `$` before a digit, before `ARGUMENTS`, or before a declared argument name. A backslash in front of any other `$` is left unchanged.

**Comment 3, on `\\$1`.** Only a single backslash directly before the token escapes it. The doubled form keeps both backslashes and `$1` still expands. A backslash also doesn't stop a `${CLAUDE_*}` variable from being substituted where that variable applies.

**Comment 4, on `$2`.** If the caller passes no third argument, the text `$2` stays in the content unchanged. A named placeholder declared in the `arguments` frontmatter list behaves differently and expands to an empty string when unmatched.

**Comment 5, on dollar signs in user input.** An argument value containing `$1` or `$ARGUMENTS` is inserted as literal text and isn't expanded. With the body `Summarize $0`, running `/summarize "$ARGUMENTS from yesterday"` gives Claude `Summarize $ARGUMENTS from yesterday`. Claude Code does still replace `${CLAUDE_*}` variables such as `${CLAUDE_SKILL_DIR}` after the arguments are inserted.